"Loop in GC," "call outside counsel" and "route to supervising attorney" are three ways that skills in Anthropic's corporate-legal plugin frame an escalation. The first goes to in-house users, the second to solo practitioners and small firms, and the third to clinics. Which wording a user gets, across all of the plugin's skills, depends on the practice setting they gave during setup with `/corporate-legal:cold-start-interview`, part of the anthropics/claude-for-legal GitHub repository.